Last month Joaquín listed a Python Model Context Protocol (MCP) server by tucking an invisible line into its README. He copied the trick to his Rust rewrite on crates.io, and now the ownership check can't find his marker even though it is plainly in the file:

```markdown
<!-- mcp-name: io.github.username/widget-mcp -->
```

The cause is how crates.io renders READMEs. The MCP Registry (currently in preview) proves ownership by finding an `mcp-name:` token in the README. PyPI and NuGet preserve HTML comments in their rendering, so the hidden form works there. crates.io strips HTML comments while converting markdown to HTML, so for Cargo packages the token never appears in the rendered page that the validator inspects.

Cargo authors must include the token as visible markdown text. Joaquín replaces the comment with a bullet:

```markdown
- MCP Registry name: `mcp-name: io.github.username/widget-mcp`
```